A freelancer building a webinar kiosk for a conference venue notices something odd. She triggers an action in the meeting, but her code never hears back, and one feature works in her test meeting but not in the client's.

The Zoom plugin's troubleshooting guide for the Zoom Meeting SDK on Electron files this under "Callback silence or partial feature behavior". A callback is a function that the SDK calls to report an event or a result. The guide advises ensuring that controller callbacks are registered before any actions are invoked, so ordering is her first check. It also says to avoid duplicate singleton initialization in multiple processes, meaning that an object meant to exist once should not be set up in several processes. For the feature that differs between meetings, she should confirm that it is available for the account type and the meeting type involved.